**What an MCP prompt is good for**

An MCP prompt, a message saved on an MCP server, fits requests that people send Claude again and again with only small parts changing. Take a team whose room-booking request asks for a room for eight at 9:00 a.m., falls back to 10:00 and then 11:00, and books the first one found. Only the date differs between meetings. Saved as a prompt, the request keeps every step, and Claude receives the whole message with the date filled in.